**Reporting and limit views that IAM actions don't check (Claude Platform on AWS)**

Token counts, cost breakdowns, request metadata, and spend limits load in the Claude Console with no IAM action check on Claude Platform on AWS, because their requests never touch the AWS gateway. The pages involved are **Usage**, **Cost**, **Logs**, and **Spend limits**, and the **HIPAA compliance** card behaves the same way. Three more pages skip the gateway with one exception apiece: the agent list on **Agents overview**, the **Compliance API** toggle on **Compliance**, and the **Request higher limits** button on **Rate limits**.